Counting the user profiles to create is not the opening move for every platform built on the Claude API. A user profile attributes requests to an end customer who uses Claude through your product. If your end customers get zero data retention from you on certain models, or get Enterprise Frontier Safeguards, an earlier step determines the number: you classify each offering, and the classification tells you how many profiles are needed.